**Memo to a new teammate: why two of our Claude API features cache differently**

You asked why the tutoring chat uses one line for prompt caching while the catalog lookup places markers by hand. The shape of each prompt explains it.

The tutoring chat is a multi-turn conversation. It sets `cache_control` once at the top level of the request, which is automatic caching. The system keeps the breakpoint (the end of the cached prefix) on the latest turn, so we track nothing. That is the default for conversations. We leave it only for a unique per-request tail, parts that change at different rates, mixed TTLs, a turn adding more than 20 positions, or a model or platform lacking the feature.

The catalog lookup has the first of those problems. Its prompt is a long shared guide followed by rows fetched for one query. An automatic breakpoint would fall after the rows, and we would pay the write premium each time for bytes never read again. So the marker goes where the shared text stops:

```json
"content": [
  {"type": "text", "text": "<shared catalog guide>", "cache_control": {"type": "ephemeral"}},
  {"type": "text", "text": "<rows and question for this request>"}
]
```

Learn to spot the mistake in the response `usage` object. `cache_creation_input_tokens` shows up on every request, yet `cache_read_input_tokens` never covers the whole shared prefix.

If the lookup later gains context that changes daily alongside tools that never change, add a marker per boundary. Automatic caching yields a single breakpoint with a single lifetime (5 minutes, or 1 hour via `ttl: "1h"`), so multiple boundaries or per-block TTLs need explicit markers.